**Two tab rules for a custom browser driver**

A state report that lists three open tabs must mark one of them as active, neither zero nor two. That holds for any number of open tabs in a driver written for the browser toolset, which is in beta in the Anthropic Python and TypeScript SDKs. The second rule concerns targeting. When a call specifies which tab to use, the driver must perform the action on that tab, and this applies to each member that takes a `tab_id`.